Requests from a wedding-invitation writer built in Ruby pass through a relay that was recently moved, and the old address answers with a redirect to the new host. Since the Anthropic Ruby SDK upgrade, calls to Claude arrive at the new host with no key attached.

Two behaviors combine here. The Ruby SDK removes the `Authorization` header whenever it follows a redirect to another origin. And in the release for Claude API version `2026-10-21`, the API key from `api_key:` or `ANTHROPIC_API_KEY` travels as `Authorization: Bearer <key>` instead of in `X-Api-Key`, so it is now removed along with that header.

"Another origin" is broader than another hostname: a redirect from `http` to `https` on the same host counts too. Send requests straight to the relay's final address, including the right scheme, so that no cross-origin redirect takes place.